A first draft of a prompt for a Claude-powered support bot is often not fit to ship until it has been tested and tuned. To know how close it is, measure the bot systematically against the success criteria you set for the project, pairing quantitative methods with qualitative ones. This practice is empirical evaluation, and a strong one both establishes production readiness and lets you optimize the prompts.